# Multiple-choice quiz: planning with the browser use tool

The browser use tool (`browser_toolset_20260801`) gives Claude member tools for working in a browser that your application runs. Pick one answer per question.

**1. You stream a Messages API response containing a `navigate` call. How does its `input` arrive?**
(a) In many partial events. (b) In one complete `input_json_delta`.

**2. Which change makes the toolset definition cheaper?**
(a) Enabling all four optional members. (b) Disabling members with `configs`.

**3. A task begins on a website and continues in a desktop spreadsheet application. Which tool fits?**
(a) Browser use. (b) Computer use.

**4. Which model supports browser use on Amazon Bedrock's Messages API?**
(a) Claude Opus 5.6. (b) Claude Opus 5.5.

## Answers

**1: b.** The toolset offers whole-input streaming only, so each member's `input` is delivered whole.

**2: b.** Disabled members lower the token count, while the four optional members together add about 880 tokens. To see the effect, get an estimate from the token counting endpoint beforehand and read the exact count from `usage` in the response.

**3: b.** Work that leaves the browser and needs a full desktop belongs to the computer use tool.

**4: b.** Amazon Bedrock lists ten models: Claude Fable 5.1, Fable 5, Mythos 5.1, Mythos 5, Opus 5.5, Opus 5, Opus 4.8, Sonnet 5.5, Sonnet 5 and Haiku 5.5. Claude Fable 5.2, Mythos 5.2, Opus 5.6 and Sonnet 5.6 have browser use on the Claude API but are missing here. Amazon Bedrock (bedrock-runtime) is a different entry with its own list.